While debugging, a developer at a courier service asked for three of the company's Claude add-ons so the output would fit on one screen. The terminal scrolled through all of them.

Nothing is broken. In the Plugins API, available to Claude Enterprise organizations only, `limit` sets how many items come in each page. Where the SDK or the `ant` CLI fetches more pages automatically, it does not cap the total. The same holds for `Limit` in C# and Go and `.limit()` in Java and Rust.

Iterating over the result in the Python SDK keeps fetching pages as needed, so the loop itself has to stop after three:

```python
client = anthropic.Anthropic()

plugins = client.organization.plugins.list(owner_type="organization", limit=3)

for count, plugin in enumerate(plugins, start=1):
    print(f"{plugin.id}: {plugin.name}")
    if count == 3:
        break
```

The client reads the Enterprise Admin API key from `ANTHROPIC_API_KEY`.